**Turning a set of files into a Skill over the Claude API**

A developer who has a directory of files with a SKILL.md file at its root, and wants the Claude API to register it as a new Skill, uploads those files in one request. The response is a Skill object that describes what was created, including its identifier and timestamps. The operation that does this is called Create Skill, and its method and path are `POST /v1/skills`.